**Beta on every platform: two Claude context features**

Some Claude features are offered everywhere yet GA nowhere. Whether a team deploys on Microsoft Foundry, Google Cloud Vertex AI, Amazon Bedrock, Claude Platform on AWS or the first-party Claude API, it gets the same beta status for context editing and for compaction. Bedrock users of Claude Mythos 5.2 or Claude Fable 5.2 should not count on keep-tail, background or on-demand compaction, since neither model is listed for those there.